**Q: Am I right that Linear documents are just Markdown when written through the API? And what are "initiatives"?**

Yes, the `content` of a Linear project or team document is Markdown. In the Linear GraphQL API, `documents(filter, first)` lists documents and `document(id)` fetches one. The linear-api skill reference in Anthropic's claude-tag-plugins repository gives this signature for creating a document, in which the input takes either a `projectId` or an `issueId`:

```
documentCreate(input: {title, content, projectId | issueId})
```

Initiatives are Linear's cross-project groupings. You read them with `initiatives(filter)` for a list or with `initiative(id)` for a single one.